A product manager stops by Priya's desk: can his team add an AI feature next quarter? Priya is product counsel, has a backlog of similar requests, and recently finished setting up the ai-governance-legal plugin from Anthropic's claude-for-legal repository. The command that answers him is:

```
/ai-governance-legal:use-case-triage
```

It runs the proposed AI use case against the team's use case registry, the table of use cases and their conditions captured during setup, and sorts it as approved, conditional or not approved. The plugin's cold-start-interview skill, which handles that setup, recommends this as the first task: triage one real use case from the backlog, which it calls "the fastest way to feel what the registry gives you." Priya can alternatively say what is on her plate and let Claude pick. The result is a draft for attorney review.